**Q: I'm seeing a weird `␛` symbol in a tool result from mcpdo. Is my output corrupted?**

No, that symbol is deliberate. `mcpdo`, the experimental MCP Inspector connection client, makes server-controlled text terminal-safe. In human-readable output, which covers results, elicitation prompts (questions a server asks mid-call) and daemon errors, control characters are replaced with visible stand-ins. The ESC character shows as `␛`.

If you need the actual values, use `--format json`. There, control characters are escaped as `\uXXXX`, so the parsed values stay unchanged while the server still can't rewrite your terminal.

```bash
mcpdo @my-server tools/call echo message:=hi --format json
```